`POST /v1/oauth/token` is the Claude API endpoint that exchanges an Azure workload's Microsoft Entra token for an Anthropic access token under Workload Identity Federation. At runtime the workload fetches the Entra token, exchanges it there, and calls Claude with the result. The Anthropic SDK runs this exchange and the refresh loop once it is given an identity token option, such as `identity_token_provider` in Python. Where the option takes a token provider, the SDK invokes the provider again on every refresh.